September's invoice worksheet at a subtitle-generation studio came up a day short. The developer had asked for Claude cost from `2026-09-01T00:00:00Z` to `2026-09-30T00:00:00Z`, reading the second date as "through the 30th."

The Usage and Cost Analytics API, currently in beta, includes `starting_at` and excludes `ending_at`, so that range stopped just as September 30 began. A full calendar month ends at the first instant of the month after it. For September 2026, the Python SDK call is:

```python
import anthropic

client = anthropic.Anthropic()

rows = client.beta.organization.analytics.cost.list(
    starting_at="2026-09-01T00:00:00Z",
    ending_at="2026-10-01T00:00:00Z",
)

for row in rows:
    print(row.cost.amount)
```

Nothing from October 1 is counted. October's request can then start at `2026-10-01T00:00:00Z`, and the two months neither overlap nor leave a gap. A 31-day month still fits, since a request may span up to 31 days.